Puzzled by a few orphan-looking files in the Amazon S3 bucket behind a photo-archive assistant, a developer at a rowing federation asks whether some scheduled process will sweep them away.

The bucket is customer-owned storage for Enterprise Frontier Safeguards (EFS, in beta), and the files are under `media/`. A write that is interrupted or repeated can leave objects there that Anthropic no longer tracks. A cleanup runs monthly and looks for such objects, but it can leave them in place. No lifecycle rule in the setup files deletes them either, so they may stay. They remain encrypted for as long as they do.

While a workspace uses the bucket, the developer should leave them as they are. If keeping them isn't possible and the storage destination isn't being deleted, the Anthropic account team is the contact.